**The zoom_events_vod_registration scopes**

`zoom_events_vod_registration` is a family of four classic Zoom OAuth scopes for registration on Zoom Events VOD (on-demand video) channels. According to the Zoom plugin's scopes reference in anthropics/knowledge-work-plugins, `zoom_events_vod_registration:read` and `zoom_events_vod_registration:read:admin` each cover List VOD Registration and Get VOD Registration Questions. `zoom_events_vod_registration:write` and `zoom_events_vod_registration:write:admin` each cover VOD channel registration and update VOD channel registration questions.